**Is there a plugin in the Claude marketplace that gives an AI agent examples of real app interfaces to work from?**

Yes, Mobbin is one. It is a plugin listed in the Claude marketplace at claude.com/marketplace/plugins/mobbin. According to its listing, Mobbin gives an AI agent 600,000+ real app screens, along with the skills to use them. The offer therefore has two parts: the collection of screens taken from real apps, and skills that let the agent put those screens to use. The figure of 600,000+ is the Mobbin listing's own claim.